**Two threads, ten shared seconds: is that 10 or 20?**

Take a Claude Managed Agents session in which two threads run during exactly the same ten seconds and nothing else runs. Measured as time with one or more threads running, the answer is 10, because overlap is counted a single time. Summed thread by thread, it is 20. The session object reports both measures. The first is `usage.active_seconds`, in the cumulative usage object, and the second is `stats.active_seconds`, in the timing statistics.